**Q: What's the most a single fix could possibly add to my Claude app's eval score?**

No more than what the cases showing that failure behavior currently lose. To get the ceiling during eval hill-climbing, count the cases that show the behavior you're targeting and add up how much of the metric it costs across them.

Suppose 3 of 100 equally weighted pass/fail train cases fail because of one behavior. A perfect fix gains at most 3 points on those 100 cases. Compare that ceiling with the eval's noise floor, the amount the score shifts by chance between runs. With a floor of about ±4 points, even the full fix would land inside the noise, and keeping or reverting it would come down largely to chance.